**One day of Claude Academy changes**

A report of the Claude Academy enrollments last updated on a single day needs a start and an end time, both with a time zone, and results sorted by update time, which the filters require. Some results may have last changed slightly ahead of the start, so expect those. The Admin API's start filters are `updated_at[gte]` and `updated_at[gt]`; its end filters are `updated_at[lte]` and `updated_at[lt]`.

```
GET /v1/organizations/academy/enrollments?order_by=updated_at&updated_at[gte]=2026-10-08T00:00:00Z&updated_at[lt]=2026-10-09T00:00:00Z
```